Choosing how a Claude API client authenticates means picking exactly one option, and the menu depends on the language. Python (`anthropic` v2) and TypeScript (`@anthropic-ai/sdk` v1) each offer five. Both have `credentials`, `config` and `profile`, and they spell the key and token differently: `api_key` and `auth_token` in Python, `apiKey` and `authToken` in TypeScript. C# (`Anthropic` v13) offers three: `ApiKey`, `AuthToken` and `ClientOptions.Credentials`. All three releases use API version `2026-10-21`.